# Worked example: token lifetime and scope on a Claude API federation rule

A team wants the access tokens minted by its workload identity federation rule to last one hour and to carry the `workspace:inference` scope. The rule currently grants `workspace:developer`.

**Credential.** The Update Federation Rule endpoint does not take Admin API keys. The engineer runs `ant auth login --scope org:admin` to get an OAuth access token with the `org:admin` scope. A token with that scope from a workload identity federation rule would also work. Below, `$ORG_ADMIN_TOKEN` holds the token.

**Request.**

```bash
curl https://api.anthropic.com/v1/organizations/federation_rules/$FEDERATION_RULE_ID \
    -H 'Content-Type: application/json' \
    -H 'anthropic-version: 2026-10-21' \
    -H "Authorization: Bearer $ORG_ADMIN_TOKEN" \
    -d '{"token_lifetime_seconds": 3600, "oauth_scope": "workspace:inference"}'
```

Both the old and the new scope are ones an OAuth caller may manage and set. Setting another scope, such as `org:admin`, may require a Console session. The value 3600 is inside the allowed range of 60 to 86400 seconds.

**Resulting cap.** The configured lifetime is not always what a token receives. Minted tokens are capped at `max(60, min(this value, 2 × remaining assertion validity))` seconds.

| Remaining assertion validity | Doubled | Cap in seconds |
|---|---|---|
| 3000 | 6000 | 3600 |
| 600 | 1200 | 1200 |
| 20 | 40 | 60 |

In the first row the configured value is the smaller number. In the second row the doubled validity is smaller. In the third row the result would fall below 60, so 60 applies.

**Error handling.** The team's script handles the general HTTP errors and one code specific to this endpoint: HTTP 403 with `error.details.error_code` equal to `sandbox_egress_restricted`.